Clicking **Save** isn't the last action when linking an AWS KMS key to a Claude Platform workspace. The irreversible change also needs a ticked checkbox, confirming that you read the documentation for customer-managed encryption keys (CMEK), and a click on **Confirm**, after which **Workspace settings updated.** appears. All of this happens on the Claude Console's Data retention page: choose the workspace from the top dropdown menu, then choose the key in the setting called **Encryption key**.